# Code review: a Python check for Claude Desktop migration status

A device-management script decides whether a computer has finished moving Claude Desktop from a cloud provider to Claude Enterprise. It receives the entries found under `imports` in `history-import-status.json`.

```python
def computer_finished(entries, org_id):
    ours = [e for e in entries if e["organization"] == org_id]
    return all(e["state"] == "complete" for e in ours)
```

**Empty result.** `all()` returns `True` for an empty list, but a computer needs at least one entry for the organization to count as finished.

**Missing state.** `nothing_to_copy` is also a finished state.

**Scanning exception.** If **Skill and plugin security scanning** is locked off for a non-HIPAA reason, such as zero data retention or customer-managed encryption keys, the entry stays `in_progress` with `skills` alone in `pending`. Treat it as finished.

**HIPAA exception.** In a HIPAA-ready organization, releases before Claude Desktop 18.19841.0 leave `skills`, and sometimes `plugins` and `marketplaces`, in `pending`. The entry is finished if nothing else is listed. From 18.19841.0 on, those three steps aren't left pending.

```python
def entry_finished(e, scanning_locked_off, hipaa_before_18_19841_0):
    if e["state"] in ("complete", "nothing_to_copy"):
        return True
    if e["state"] != "in_progress":
        return False
    pending = set(e["pending"])
    if scanning_locked_off and pending == {"skills"}:
        return True
    return (hipaa_before_18_19841_0 and "skills" in pending
            and pending <= {"skills", "plugins", "marketplaces"})

def computer_finished(entries, org_id, **flags):
    ours = [e for e in entries if e["organization"] == org_id.lower()]
    return bool(ours) and all(entry_finished(e, **flags) for e in ours)
```

**Caching.** Don't store a passing result as final. An app update or a newly enabled step from Anthropic can return `complete` to `in_progress`, and `no_third_party_profile` or `no_third_party_sessions` entries change once the user creates chats or sessions with the cloud provider.

**Follow-up actions.** A pass must not remove `importThirdPartyHistoryIntoOrgUUID` or the cloud provider app's Claude (third-party) data, even with empty `gaps`, since **Settings > Privacy > Import** needs them.